**Which Python method and type hints for a compaction call?**

*I type-check everything. In Anthropic's Python SDK, where does the summarize option go, and how should the history list be annotated?*

On-demand compaction, in which your application asks Claude for a conversation summary, is in beta, so the call is `client.beta.messages.create` with the beta name in `betas`. Annotate the history as `list[BetaMessageParam]`, imported from `anthropic.types.beta`:

```python
import anthropic
from anthropic.types.beta import BetaMessageParam

client = anthropic.Anthropic()

history: list[BetaMessageParam] = [
    {"role": "user", "content": "Help me plan a vegetable garden."},
    {"role": "assistant", "content": "Start by listing your beds and their sunlight."},
    {"role": "user", "content": "Three beds, all in full sun."},
]

response = client.beta.messages.create(
    model="claude-opus-5-6",
    max_tokens=16000,
    betas=["compact-2026-09-04"],
    messages=history,
    compaction={"type": "summarize"},
)
```

The `compaction` argument turns this into a summary request, and `response.stop_reason` comes back as `"compaction"`. Note that `max_tokens` also covers any thinking.